`ANTHROPIC_API_KEY`, `ANTHROPIC_AUTH_TOKEN` and an `ant auth login` profile are the credential sources that the Anthropic PHP SDK can resolve on its own. The first two are environment variables; the third is a profile from the Anthropic CLI's `ant auth login` command. Any one of them lets a Claude Managed Agents script construct its client without arguments:

```php
use Anthropic\Client;

$client = new Client();
```